The statistics methods of the Zoom Video SDK UI Toolkit subscribe an app to quality data so that it can monitor connection quality. The ui-toolkit skill of the partner-built Zoom plugin for Claude names three of them, one per media type:

- `subscribeAudioStatisticData()` provides audio quality stats.
- `subscribeVideoStatisticData()` provides video quality stats.
- `subscribeShareStatisticData()` provides share quality stats.